Back-office staff need performance explained, listings kept up, inventory and order alerts acted on, prices and promotions set, and campaigns drafted. An agent can take on these jobs after a deployment implements `MerchantBackend` across its analytics, catalog, inventory, pricing and campaign systems. None of its writes applies directly: each is staged, and the approval surface of the host application applies it. In anthropics/commerce-agents this is the merchant agent, whose five flows sit as skills in `merchant-agent/skills/`.